`"mount_path": "/data.csv"` looks like it points at the filesystem root, but in Claude Managed Agents (beta) it does not. The `mount_path` field of a file resource should be absolute, starting with `/`, and the platform roots it under the session's uploads directory. This Python SDK call therefore puts the file at `/mnt/session/uploads/data.csv`, not at `/data.csv`:

```python
session = client.beta.sessions.create(
    agent=agent.id,
    environment_id=environment.id,
    resources=[
        {
            "type": "file",
            "file_id": file.id,
            "mount_path": "/data.csv",
        },
    ],
)
```